Step 1 of the `deposition-prep` workflow, in the litigation-legal plugin of Anthropic's claude-for-legal repository, is titled "Who is this witness?" It has Claude identify the witness's name, role and relationship to the case, and then why the witness is being deposed, meaning what counsel needs from this person. That reason connects to the case theory. If the witness can establish the pivot fact, the fact the case turns on, it becomes the centerpiece of the deposition outline.